Adding a dependency to a ski resort's snow-report script takes a review that nobody has time for this week. Boto3, the AWS SDK for Python, is already installed, and the developer wonders whether it is enough to reach Claude.

It is. Claude on Amazon Bedrock can be called from an AWS SDK directly, with no Anthropic SDK involved. The script creates a `bedrock-runtime` client, serializes the request as JSON and passes it to `invoke_model`:

```python
import boto3
import json

bedrock = boto3.client(service_name="bedrock-runtime")
body = json.dumps(
    {
        "max_tokens": 256,
        "messages": [{"role": "user", "content": "Hello, world"}],
        "anthropic_version": "bedrock-2023-05-31",
    }
)

response = bedrock.invoke_model(
    body=body, modelId="global.anthropic.claude-opus-5-6"
)

print(json.loads(response.get("body").read()).get("content"))
```

The model ID travels in `modelId`, outside the JSON, while the developer sets `anthropic_version` inside it. The reply's `body` is read and parsed before `content` is available. Claude Opus 5.6 is a Covered Model, so its data retention requirement must be met before the first call.